`computer_20251124` and `skills-2025-10-02` are both starting points for documented migrations on Claude Platform. The first concerns the Computer Use tool, where the migration steps lead from `computer_20251124` to `computer_toolset_20260801`. The second concerns the Skills API, served at `/v1/skills`, which has migration steps from `skills-2025-10-02`. The two migrations are separate, each applying to its own part of the platform.